The Claude Admin API lets an admin decide on a connector request by either approving or denying it. A denial carries one further choice: whether it also blocks the connector. Blocking is therefore an option that the admin selects when denying. Anthropic announced this on December 9, 2026 as part of the connector endpoints, which are in beta on Enterprise plans and don't include HIPAA organizations.